**A calculator that Claude Opus 5.6 should use for every sum**

Demanding the call is not an option here, because Claude Opus 5.6 returns a 400 error for the forcing types of `tool_choice` (`any` and `tool`), as does Claude Fable 5.2. Three measures take its place. Write in the prompt that arithmetic questions should go to the calculator tool. Turn on strict tool use with `"strict": true` in the tool's definition, so that every completed call fits its `input_schema`. Inspect each response for a `tool_use` block, since the model might answer in plain text anyway. Throughout, `tool_choice` stays at its default type, `auto`.